"Send it to us in OCSF," says the analyst who runs log monitoring for an online chess club, and the club's lone developer has to look the term up. He had planned to invent his own column names for the records of staff signing off on recommended settings in the club's Claude organization.

OCSF stands for Open Cybersecurity Schema Framework. The records are Security posture events from the Compliance API Activity Feed, and they can be mapped to OCSF. Anthropic's "Map Security posture events to OCSF" page describes the mapping.

The developer first needs the events. With a Compliance Access Key that covers the organization and has the `read:compliance_activities` or `read:org_audit` scope, he requests `GET /v1/compliance/activities` with `activity_types[]=org_security_control_attestation_updated`. Each activity carries fields such as `control`, `action`, `status`, `actor` and `created_at`.